The expensive tail of a Claude API workload is the small group of tasks that absorbs a disproportionate share of spend. This concentration appears even when every task succeeds, so it is not only a matter of failures and retries. In one research run of 20 problems, two problems carried 43% of the spend. Cost comparisons between Claude models should therefore look at the hardest tasks, since that is where the money goes.